"The Founder's Playbook: Building an AI-Native Startup", a guide on claude.com, opens with two claims about how AI is reshaping startups. One is that founders who have never written a line of code are shipping production applications today. The other concerns the lean 10-person unicorn, a unicorn being a startup of very high valuation: the guide says it "has gone from scrappy underdog story to deliberate plan of action."